`_source` is a hidden column that follows every data column in the `Review` sheet of the workbook built by the tabular-review skill (corporate-legal plugin, anthropics/claude-for-legal). It holds the supporting text in the form `[quote] | [location]`. The skill's Excel Output Spec also places the same quote and location in a cell comment on the data cell, so a reviewer can see them on hover while `_source` remains hidden.